**`tool_use_id`, `toolset_name` and `content` in a computer result**

`tool_use_id`, `toolset_name` and `content` are the fields that follow `"type": "tool_result"` when you answer a call to Claude Platform's computer use toolset, `computer_toolset_20260801`. The first repeats the `id` of the `tool_use` block being answered. The second is always `"computer"`, on error results as well as successful ones. The third is either a string or a list of content blocks, such as a screenshot image. A Python helper shows the shape:

```python
def computer_result(block, content):
    return {
        "type": "tool_result",
        "tool_use_id": block.id,
        "toolset_name": "computer",
        "content": content,
    }
```